# Session retention and session import in Claude Desktop managed configuration

Administrators control Claude Desktop through managed configuration. Each setting has an MDM key name, deployed by plist or registry, and an equivalent JSON shape for a local file or a bootstrap URL that serves configuration remotely. Several settings deal with stored sessions.

**Retention periods.** Claude Desktop v1.52386.0 (2026-09-10) introduced one integer key for each kind of session. `chatSessionRetentionDays` holds the Chat retention period, `coworkSessionRetentionDays` the Cowork period, and `codeSessionRetentionDays` the Code period. In JSON the names are shorter and sit in a `sessionRetention` object: `chatDays`, `coworkDays` and `codeDays`.

**Suspending deletion.** The same release added a boolean, `sessionRetentionHold`, which suspends session deletion. Its JSON name differs noticeably from the MDM name: it is `sessionRetention.legalHold`.

```json
{
  "sessionRetention": {
    "chatDays": "<integer>",
    "coworkDays": "<integer>",
    "codeDays": "<integer>",
    "legalHold": "<boolean>"
  }
}
```

**Bringing older sessions in.** An earlier release, v1.44121.1 (2026-09-02), added the beta boolean subfield `claudeAiImport.automatic3pImport`, which defaults to `false`. It concerns third-party sessions that a computer stored before an organization ID was configured. Two conditions must both hold for it to act: the subfield is `true`, and `deploymentOrganizationUuid` is set. The app then copies those earlier sessions into that organization's session store. The copy runs in the background and happens once per device. The `enabled` subfield has no bearing on it, because `automatic3pImport` works independently of `enabled`.